**Q: How well does Claude Fable 5 stick to saved instructions compared with older models?**

Anthropic reported on this in its article "Working with Claude Fable 5 in Claude Cowork," published July 16, 2026. The company said it had found that Claude Fable 5 follows standing instructions more closely than earlier models, and that it is better at using saved material when needed.

The finding came with Anthropic's advice on tuning Claude's writing in Claude Cowork. That advice covered adding style preferences to project instructions and having Claude save what it learns from your past writing as a skill it can call on the next time you do similar work.